**Q: Do teams actually ship features faster once they're off legacy code, or is that wishful thinking?**

According to Anthropic's Code Modernization Playbook, they do. The playbook says development teams see a dramatic acceleration in feature delivery once the constraints of legacy systems are lifted, and that projects which would have taken multiple months compress to weeks. The reason it gives is the removal of technical barriers. On a legacy system, those barriers previously demanded specialized knowledge and careful orchestration, and eliminating them is what shortens the schedule. The playbook files this under speed and scale, one of the returns it attributes to code modernization.